**Design Note: The Evaluator-Optimizer Pattern for Claude Workflows**

*Purpose.* This note describes evaluator-optimizer, a workflow pattern for features built with the Claude API. A workflow is a series of calls to Claude that follows predetermined steps.

*Roles.* The pattern has two. The producer takes input and creates output. The grader evaluates that output against some criteria.

*Flow.* Input goes to the producer, and the producer's submission goes to the grader. From there, one of two things happens. An accepted submission becomes the output. A submission that the grader does not accept causes feedback to travel back to the producer for improvement. The cycle of producing, grading and feeding back repeats until the grader accepts.

*A concrete case.* An image-to-CAD workflow, which turns an image of a metal part into a 3D model, follows this pattern:

| Pattern element | In the image-to-CAD workflow |
|---|---|
| Producer | Claude using the CadQuery library to model the part and create a rendering |
| Grading | Claude comparing the rendering against the original image |

*Why name the pattern.* Identifying different workflows gives developers a set of repeatable recipes for implementing their own features. Evaluator-optimizer is one such recipe that has worked well for other engineers, which makes it worth considering when a feature has output to create and criteria to check it against.

*Limit.* Recognizing that a feature fits this pattern accomplishes nothing by itself. The developer still has to write the actual code for the producer, the grader and the feedback loop that joins them.